Avoiding an unintended switch of Claude's on or off state in a Slack workspace requires stating that state in the Terraform configuration. When the stored value is cleared, a workspace where Claude was off may find it on, and one where Claude was on may find it off. An explicit value removes the uncertainty, which is why the Anthropic provider's documentation advises setting `enabled` in the `settings` of `anthropic_beta_claude_tag_slack_workspace`. To keep Claude off, for example:

```terraform
settings = {
  enabled = false
}
```